**Q: How does a feature risk assessment from the product-legal plugin wrap up? Is there a fixed list of next steps?**

It ends with a next-steps decision tree, a set of possible follow-up paths for the lawyer to choose from. The feature-risk-assessment skill in Anthropic's claude-for-legal repository tells Claude to follow the tree defined under `## Outputs` in the plugin's CLAUDE.md and to customize the options to the assessment it just produced.

There are five default branches: draft the X, escalate, get more facts, watch and wait, and something else. The skill calls them "a starting point, not a lock-in," so the branches can be adapted to the feature at hand. The choice stays with a person: "The tree is the output; the lawyer picks."